`rendering/claude-artifact.md`, in Anthropic's `k12-lesson-plan-creation` skill (anthropics/k12-teacher-skills), has Claude draw any math figure that must be exact with a short Python script, written and run each time, and not by hand in HTML. Claude uses matplotlib if the sandbox has it, since it writes both formats:

```python
fig.savefig("figure.svg")
fig.savefig("figure.png")
```

Otherwise it writes plain SVG from the standard library. Figures are sized in inches (`figsize`, or 96 px per inch in SVG) so they print at true size, and each is drawn once and reused wherever it appears.